`time_bucket_width` controls how finely Claude usage data is divided over time. Choosing a finer width makes scheduled spikes visible, such as a job that fires at the same hour each night, and those spikes are candidates for batch processing. A spike shows only when requests ran. Whether anyone was waiting for the results is a question for the people who own the application, and their answer determines what counts toward batch savings.